# Default approvals in Claude for Government

An approval prompt is the point at which Claude Desktop stops and asks the user before Claude acts. In Claude for Government, the defaults divide actions into those that prompt and those that are confined by other means.

Three kinds of action prompt by default. The first is each web search. The second is a request from Claude, in Cowork, to add another folder to the session. The third is a connector action, with one exception: in Claude Desktop 20.3155.0 or later, some read-only tools, such as those of the Microsoft 365 connector, don't prompt.

Other actions in Chat and Cowork rely on boundaries. Shell commands need no approval because they run in the sandbox virtual machine, although Chat on versions earlier than 2.110.0 prompts for every shell command. Web page fetches proceed unprompted and are checked against the egress allowlist, the organization's list of permitted outbound hosts. Claude's file tools have a boundary as well. They write only to attached folders, the session's working folder, memory, and folders listed in **Allowed workspace folders**.

Users can reduce prompting themselves. Most tools offer **Always allow** on the prompt, which suppresses that prompt for that user from then on. Administrators can take this option away for three built-in tools:

| Card | Sub-setting |
|---|---|
| **Web search** | **Require approval for each search** |
| **Web fetch** | **Require approval for each fetch** |
| **Shell commands** | **Require approval for each command** |

With one of these sub-settings turned on, **Always allow** no longer suppresses the prompts of the matching tool.